The clause `actor.type != "system_actor"` removes automatic changes from two of Anthropic's sample Security posture rules, the one for accepted risks and the one for controls attested as Failed. An automatic change in the Compliance API Activity Feed, such as an attestation that ended (`lapsed`), retains the attestation's `status` even though it is not an acceptance. The Failed-control query shows the clause in place:

```sql
type == "org_security_control_attestation_updated"
AND status == "control_failed"
AND actor.type != "system_actor"
```